**Q: I usually brainstorm gifts with Claude and only check old texts if I run out of ideas. Is that the right order?**

Try reversing it. Check your messages before you start. In Claude for Desktop on a Mac, add the Read and Send iMessages extension first, which lets Claude search your messages, and then ask Claude to look for gift hints.

The reason is that the perfect ideas may already be buried in conversations from months ago. Your wife might have named a skincare brand she wanted to try, or your son might have texted about basketball shoes. Ask Claude to pull out anything that looks like a gift hint, and then move on to brainstorming with those hints in hand.